**`CLAUDE_GATEWAY_PROXY_IS_EGRESS_BOUNDARY`**

`CLAUDE_GATEWAY_PROXY_IS_EGRESS_BOUNDARY=1` turns on proxy-only egress for the Claude apps gateway (v2.1.277 or later), so the gateway passes hostnames to the forward proxy without resolving them. The switch is an environment variable so that nothing in `gateway.yaml` can relax the gateway's address check. Set it next to the proxy variables, with `CLAUDE_GATEWAY_ALLOW_LOOPBACK` not turned on, and only when the proxy's allowlist is at least as strict as the gateway's own check.

```bash
export HTTPS_PROXY=http://proxy.corp.example.com:3128
export NO_PROXY=
export no_proxy=
export CLAUDE_GATEWAY_PROXY_IS_EGRESS_BOUNDARY=1
```